**"From" changes and `CHANGELOG.md` together**

The "From" changes are per-release lists for a self-hosted Claude Managed Agents upgrade, and you apply the list for your installed release plus those for all later ones. `CHANGELOG.md` in the new archive adds the less common changes. Read the entry for each release after yours and watch for security fixes that call for replacing keys. For the upgrade steps themselves, follow Anthropic's upgrade documentation in place of the changelog's procedure.